A travel booking assistant switches a corporate client's traffic to its safeguarded workspace after a fixed short delay. The developer suspects a timer is the wrong signal and wants a real go-live condition.

For Enterprise Frontier Safeguards (EFS) on Claude Platform, the signal is on the client's user profile. Retrieve it with `GET /v1/user_profiles/{id}` and read `programs.efs.status` (`Programs.Efs.Status` in C# and Go).

* **`pending`:** Anthropic hasn't decided. The client's requests stay out of the workspace with EFS on, and the code checks again later.
* **`active`:** Anthropic approved the client. The code continues only once two features, `storage` and `human_review_exemption`, are also `active`.

The timer should give way to three checks: the status and both features must each read `active` before onboarding proceeds.